A chat creation returned by `GET /v1/compliance/activities` in the Claude Compliance API includes these fields, among others:

```json
{
  "id": "activity_01DeFgHjKmNpQrStUvWxYzAb",
  "created_at": "2026-04-10T08:09:10Z",
  "organization_id": "org_01Wv6QeBcDfGhJkLmNpQrSt8",
  "organization_uuid": "abcdef01-2345-6789-abcd-ef0123456789",
  "type": "claude_chat_created",
  "claude_chat_id": "claude_chat_01CdEfGhJkMnPqRsTuVwXyZa"
}
```

The timestamp is RFC 3339 and the ID is unique. Both organization fields are `null` when no organization applies, as with account-level activities, and on a copy they name the organization it was copied to. `claude_chat_id` is type-specific, as `claude_file_id` is for file events. An `actor` union, shaped by its own `type`, completes the record, which is called an Activity object.